An engineer has a long technical description of his infusion pump and several pages of test results. He would like a drafting tool to take all of it into account without being fed the same material again at every stage.

The clinical-trial-protocol-skill in Anthropic's anthropics/healthcare repository supports this through what it calls rich initial context. In Step 0, when the intervention (the device or drug under study) is initialized, users can provide substantial documentation, technical specifications or research data. The skill preserves that material in the `initial_context` field of `intervention_metadata.json`, a file in its `waypoints/` directory. Later steps reference this context for more informed protocol development.

The engineer should therefore supply the pump's specifications and test data during Step 0, where they are saved for the research and writing steps that follow.